**The Mute Steward's progress comments switch**

**Mute Steward's progress comments** is a switch under **PR Steward** in **Settings > Code** on claude.ai. Turning it on mutes PR Steward, the Claude Code agent for GitHub pull requests, on every pull request that you open, so it skips most progress-only comments. The mute begins the next time PR Steward starts on a pull request, and it stays in place after you comment `@claude steward unmute`. If you selected the **Off** option, select another option to show the switch.